While moving a customer-support widget from version 2 to version 3 of Zoom's SDK, a developer notices that the code for joining a meeting still hands over the app's secret directly.

According to the SDK Upgrade Guide in the partner-built Zoom plugin in Anthropic's knowledge-work-plugins repository, the `sdkSecret` parameter of `client.join()` was removed in v3.x. The v3.x call passes `sdkKey`, `meetingNumber` and a new `signature`, which is generated server-side:

```javascript
// Old (v2.x)
client.join({
  sdkKey: key,
  sdkSecret: secret,  // REMOVED in v3.x
  meetingNumber: number
});

// New (v3.x) - signature generated server-side
client.join({
  sdkKey: key,
  signature: serverGeneratedSignature,  // NEW
  meetingNumber: number
});
```

The guide's stated action is to update to server-side signature generation for security. The developer's server produces the signature, and the widget passes that value to `client.join()` in place of the secret.